**Q: My plan was to let Claude in Chrome go anywhere at first and clamp down if problems show up. Sound reasonable?**

The recommended order is the reverse. Start with a more restrictive allowlist, the list of sites Claude is permitted to access, for the security of your organization's data. Then expand access over time as you become comfortable with how the extension behaves. In practice, an owner on a Team or Enterprise plan would begin by allowing a small set of sites and add more as confidence grows. The same list also governs the Claude Cowork browser built into the Claude Desktop app, so a narrow starting list limits Claude there as well.